**Is sharing a Remote Control session in Claude Code any riskier than sharing a cloud session?**

It can show more, because a Remote Control session touches your own computer. On top of the conversation, tool calls and results that any shared Claude Code session exposes, recipients of a Remote Control session can see two additional things. The first is the contents of files that Claude read on your machine during the session, and this includes files outside the folder where you started the session. The second is the text and screenshots of pages that Claude opened during the session through the Claude in Chrome extension, including sites where you are signed in. Look for both before you send the link, and keep the session **Private** if recipients shouldn't see them.